`ListVaults` and `GetVault` divide the vault read routes on Claude Platform on AWS between them. As AWS IAM actions in the `aws-external-anthropic` namespace, they map as follows:

| Action | Routes |
| --- | --- |
| `ListVaults` | `GET /v1/vaults` |
| `GetVault` | `GET /v1/vaults/{id}`, `GET /v1/vaults/{id}/credentials`, `GET /v1/vaults/{id}/credentials/{id}` |

`GetVault` thus handles one vault, its list of credentials and any single credential. Credential secret fields are write-only and are never returned by it.